**What did property managers do with the hours AppFolio's Claude features freed up?**

Anthropic's case study on AppFolio, a real estate software company, says property managers are using their reclaimed time to focus on higher-value activities. Teddy Ho, AppFolio's Principal Product Manager, described the outcomes as a spectrum: "We've seen the full range of benefits. From teams getting more important tasks done to employees having better work-life balance." For scale, AppFolio's beta customers, who are property managers, reported saving about 11 hours per week on communications alone with the Claude-powered messaging system.